An embedded-systems engineer is sketching a controller that must run unattended for months. He has three questions: how the model acts on physical equipment, how one conversation lasts that long, and what takes over when something fails.

The Code with Claude session "Claude and Sol the Trophy Tomato" describes a system with a part for each question. According to its description, Claude (no model version is named) kept a tomato plant alive for 100 days with zero human intervention, using three components. The first was a sensor-to-actuator loop, which links measurements to devices that take physical action. The second was self-compacting context, meaning the conversation's working text gets condensed by the system itself, which sustained a months-long conversation. The third was a guardian daemon, a background process, which provided fail-safe recovery. The engineer can compare his own design against those three parts.